A pet-boarding business cut its agent's outbound access down to the booking system's host. With the network that tight, the developer figures the booking key needs no further thought.

In Claude Managed Agents (beta), limits do not replace each other. Limiting the environment's hosts controls where traffic can go. It does not stop the agent from using a credential on a host you allowed. The booking host is allowed, so a script the agent was tricked into running could still use the key there to read every customer's reservations.

The developer keeps the host restriction and layers other limits on top: the key goes into a vault, risky actions need approvals, and the tool set shrinks. They also reduce the key's permissions at the booking service, because the Managed Agents settings do not limit those.